# Worked example: a monthly token allowance in Claude Desktop

An IT team runs Claude Desktop through a gateway that enforces a monthly budget. The team also wants a token allowance for each person, and it wants every allowance to start over on the same date.

**Step 1: pick the mechanism.** Claude Desktop has token limit keys that limit each user's tokens. This limit is separate from the gateway's budget, and the app can warn users before they reach it. The team configures those keys and checks where the limit applies.

**Step 2: update the devices.** A count that restarts on the first of each month at 00:00 UTC requires Claude Desktop 20.24353.0 or later. The team completes the update before it changes any configuration.

**Step 3: check the gateway.** If the team uses a Claude apps gateway, it confirms that the gateway knows `inferenceTokenWindowPeriod`. One that doesn't know the key won't start when the key is in its configuration.

**Step 4: set both keys.**

| Key | Value |
| --- | --- |
| `inferenceTokenWindowPeriod` | `monthly` |
| `inferenceTokenWindowHours` | `720` |

Every user's token count now starts over at 00:00 UTC on the first of the month.

**Step 5: warn about the gateway budget too.** The token warning concerns the token limit, so the team adds its own line about spend. It sets the `banner` configuration key, which puts a one-line notice across the top of the app window. The team serves configuration per user from a bootstrap server, so each person's banner can state an individual figure, for instance "You have used 82% of your monthly budget."